Switching models partway through a conversation makes the next response re-read the entire history uncached. Because of this, Claude Code 2.1.108 improved `/model` so that it warns the user before such a switch. A related notice arrived in the same version for sessions where caching is turned off: if prompt caching is disabled via environment variables matching `DISABLE_PROMPT_CACHING*`, Claude Code shows a warning when it starts.